Quarter's end brings a localization director a string of questions from leadership: which outside agencies and translators are assigned to what, how many words went through translation, and how many projects and users the organization has on its platform.

His organization runs on Smartling, and the Smartling MCP server in the Claude plugin marketplace reaches this administrative information. According to its listing, users can review vendor and translator assignments, word count reports and workflow details. They can also list projects, users and accounts across their Smartling organization. With the plugin added to Claude, the director can ask for the current assignments, pull the word count reports, look at workflow details and get lists of projects, users and accounts, then answer leadership from what comes back.